To tell a client which scopes are needed for access to a resource, a Model Context Protocol (MCP) server can state them directly in the authentication challenge it sends. Version 2026-07-28 of the MCP specification allows this in the `WWW-Authenticate` header, the same header that can carry the `resource_metadata` URL. The parameter for the purpose is named `scope`, and the Scope Selection Strategy part of the specification governs its semantics and how clients act on it.